Kwame's hotel-booking agent looks up house rules early in a shift and needs them again for later guests. He fears that throwing away bulky search results will also erase what the agent learned from them.

SDK-based compaction, enabled with `compaction_control` on the beta `client.beta.messages.tool_runner` in the Anthropic Python SDK (0.74.1 or later), discards the history at a token threshold but keeps a summary. In the Claude Cookbook support-ticket example from November 24, 2025, that summary had a dedicated section for reusable facts found in knowledge base searches:

```
### Key Knowledge Base Info Learned
- Account: Password reset links expire in 1 hour, sent from noreply@support.example.com
- Billing: Refunds take 5-7 business days, pro-rated for annual plans, billing on same date monthly/yearly
```

Those facts remained available for later tickets although the full search results were gone. Kwame should note that server-side compaction is recommended for Opus 4.6.